**`unrouted_domains` on `org_idp_connection_deleted`**

`unrouted_domains` is an optional array of strings on the `org_idp_connection_deleted` activity in the Claude Compliance API, available through GET `/v1/compliance/activities`. That activity records the removal of an identity provider connection from the parent organization. The array names the verified domains whose single sign-on (SSO) was routed through the deleted connection. After the deletion, those domains no longer route anywhere.